By the time a city's official notice reaches Henrik, who sells electric buses, he has too little time to prepare a good offer. He wants to hear about a fleet replacement while officials are still talking it over.

Civic IQ, listed in the Claude marketplace for companies that sell to US state and local government, has a type of data called pre-RFP signals. These are projects that agencies discuss in public council and board meetings. According to the Civic IQ listing, such discussion comes "often months before a solicitation is published", a solicitation being the RFP, RFQ or bid itself. The word "often" matters, since the listing does not promise that lead time for every project.

Henrik can ask in plain language inside Claude for meeting discussions about bus purchases, and Civic IQ searches its government data. A Civic IQ account is required, and signal search is included in the free plan.